**Q: What happens to a prototype or Beta MCP extension that nobody works on anymore?**

SEP-3392, the Model Context Protocol's Extension Lifecycle process (created 2026-09-25), provides two routes to the archive for Experimental and Beta extensions.

The first is withdrawal: an Extension Maintainer, one of the maintainers listed in the repository's `MAINTAINERS.md`, MAY withdraw the extension, and it then moves to `specification/archived/`. The second is inactivity: the Core Maintainers MAY archive an Experimental or Beta extension that has gone six months with no merged change and no Working Group or Interest Group activity. Both kinds of silence are part of that condition, and archiving is permitted rather than automatic. Separately, Core Maintainers can archive an Experimental extension at any time.

Withdrawal and the inactivity rule do not cover Stable extensions, which end through deprecation.